The head of a corporate strategy team wants a Monday slide of who raised money last week, and now and then a look at what one particular fund has been backing. He wonders whether both requests use the same query. In the funding-digest skill of the S&P Global plugin, they differ in the `role` passed to `get_rounds_of_funding_from_identifiers`. The skill says deal flow digests, the recaps of recent funding rounds, almost always need `role="company_raising_funds"`, which looks at rounds from the side of the company receiving capital. The investor role, `company_investing_in_round_of_funding`, is to be used only when specifically analyzing an investor's portfolio activity. His Monday slide takes the first role and his look at the fund takes the second. The skill warns that the wrong role returns empty results silently.